**Q: Does enabling strict mode on a tool mean Anthropic holds on to my conversations?**

It doesn't. With strict tool use (`strict: true` on a Claude API tool definition), your prompts and Claude's outputs are not stored. The one thing that is cached is the JSON schema, and it is kept for up to 24 hours since it was last used.

In terms of zero data retention (ZDR), the feature's eligibility is listed as "qualified". Restrictions apply to Covered Models, so check whether the model you call falls into that group. In short: conversation content isn't stored, the schema is cached for at most 24 hours after its last use, and the Covered Models restrictions still apply.